A botanist in Lyon searches her disk for a table called "été" that the standalone Claude Science app saved, and nothing turns up. In the app's **orgs** folder, names leave out accented and non-English letters, and a file renamed in the app may still have its old name. Searching by extension gets around both problems, as in this Mac or Linux command:

```bash
find ~/.claude-science/orgs -iname "*.csv"
```

Several similar results may appear, because each version is a separate file with a name like `v1a2b3c4d_Figure2.png`. Tempting as it is to tidy those names, she should copy the files she needs elsewhere. Originals shouldn't be moved, renamed, or edited, so that they can still be added to Claude.